# Worked Example: Three Diagnoses in a macOS Zoom Meeting SDK App

Suppose a developer maintains a macOS app built on the Zoom Meeting SDK with a custom UI. After an SDK upgrade, the custom interface misbehaves and some delegate callbacks no longer arrive. The developer works through "macOS Common Issues", the troubleshooting guide in the Zoom plugin for Claude, found under `partner-built/zoom-plugin` in the `anthropics/knowledge-work-plugins` GitHub repository.

The missing callbacks fall under what the guide calls delegate callback gaps. The developer first reads the setup code to see whether delegate and controller registration takes place before each feature is used, since the guide requires that order. Next comes object lifetime: the guide says coordinator and service objects should be kept strongly referenced through the session lifecycle, so the developer confirms that the app holds them for that long.

For the interface problem, the developer turns to the advice on custom UI regressions and runs the default UI. The guide recommends verifying that it still works in order to isolate custom layer issues. Because an upgrade has just happened, the developer also re-checks rendering and feature-controller dependencies, as the guide advises after SDK upgrades.

The upgrade itself brings in a third category, version drift. Here the developer compares the API reference map, looking for renamed interfaces and for interfaces that are newly required. The developer then re-runs feature-level tests on the four modules that the guide names: breakout, share, annotation and AI companion.